**Admitting one identity from one tenant**

To let a single managed identity in a single Microsoft Entra tenant call the Claude API from an AKS (Azure Kubernetes Service) pod, Anthropic needs to check the identity's object ID and the tenant ID on the Entra-issued token. A federation rule performs that check through `match.claims`, and also names the issuer, service account, workspace, scope and access token lifetime:

```json
{
  "name": "azure-inference-worker",
  "issuer_id": "fdis_...",
  "match": {
    "audience": "<APP_ID>",
    "claims": { "oid": "<object ID>", "tid": "<TENANT_ID>" }
  },
  "target": { "type": "service_account", "service_account_id": "svac_..." },
  "workspace_id": "wrkspc_...",
  "oauth_scope": "workspace:developer",
  "token_lifetime_seconds": 600
}
```